# Briefing: four things the `legal-hold` skill leaves to people

**Subject:** the `legal-hold` skill in the litigation-legal plugin of Anthropic's claude-for-legal repository, which drafts and tracks legal hold notices (instructions to custodians to preserve potentially relevant documents and communications).

The skill states four limits on its own role.

**Preservation is not enforced by the skill.** Its part is issuing the notice. The actual preserving is done by IT and by the custodians. When a custodian leaves the company, the skill raises a flag so that IT can preserve that person's material at system level, but it never reaches into those systems itself.

**Scope is the user's judgment.** Working from the matter context, the skill proposes what the hold should cover, and the user confirms it. The skill names a cost on each side: an overly broad scope brings operational burden, and an overly narrow one brings spoliation risk, meaning exposure over relevant material that was lost or destroyed.

**Refreshes wait for review.** Each hold carries a `next_refresh` date in the matter log, `_log.yaml`. The arrival of that date does not send anything automatically. Before the refresh notice goes out, the user reviews any scope changes.

**Sending is manual.** The skill's output is a drafted .docx file, which the user emails according to house convention. A Gmail/O365 MCP integration that could send the notice directly after user review is mentioned only as a possible future integration.

In practice, the skill proposes, drafts and flags, while the user confirms scope, reviews refreshes and sends notices, and IT and custodians carry out the preservation.